An online tutoring company has opened a second address for its scheduling service and wants Claude, working in Slack, to reach it with the key it already uses. The developer plans a small request that carries only the longer host list.

That request would be incomplete. The key is stored as a credential in a Claude Tag Bundle, a holder of secrets that Claude uses for outside services, and the Claude Tag API (in beta, limited to Claude Enterprise organizations) requires the secret on some credential updates. Adding a host is one of them. The update has to carry the `auth` object with the secret along with the full `allowed_hosts` list, since a sent list replaces the stored one. No API response contains the secret, so the developer supplies it from the company's own copy.